**Cloud key guides as followed by an EFS platform's customer**

The AWS KMS, Google Cloud KMS and Azure Key Vault key setup guides for Claude apply with adjustments when the reader is a customer of a platform that uses Enterprise Frontier Safeguards (EFS) on Claude Platform. Wherever a guide asks for an Anthropic organization ID, the customer enters the platform's ID, even when their company has an organization of its own. Parts headed "In Claude" and anything about the Claude Console are skipped, since the platform does that work. An instruction to contact Anthropic means contacting the platform.